**Decision guide: where to go once the AWS KMS key exists**

You have a key ARN from AWS KMS and want to use it as a customer-managed encryption key (CMEK). Four questions decide the route. If the Claude Console sidebar shows **Account managed by AWS**, none of them applies, because Claude Platform on AWS has its own CMEK setup.

**1. Which product holds the data?**
- Claude Enterprise: add one key in claude.ai. It applies to the organization as a whole.
- Claude Platform: do three things in order. Add the key, verify it, and attach it to a workspace.

Adding the key on Claude Enterprise and attaching it on Claude Platform are both irreversible.

**2. On Claude Platform, by hand or by script?**
The Claude Console handles adding and attaching through its interface. The Admin API is the alternative when you want this part scripted.

**3. In the Console, can you see Encryption keys?**
Go to the Data retention page and look for the section called **Encryption keys**. The direct address is platform.claude.com/data-controls/retention#encryption-keys. When the section is absent, open the dropdown menu at the top of the page and choose **Organization**.

**4. Does the Claude Platform organization have legacy zero data retention?**
Legacy zero data retention (Legacy ZDR) adds two actions to the attach step. After selecting the workspace, choose **Standard data retention**, which makes the **Encryption key** setting appear. After clicking **Save**, click **Accept** on the data retention terms.